The Done section of `TASKS.md` is not meant to be a permanent archive under the task-management skill of Anthropic's productivity plugin. Done is where completed tasks are moved, with a checked box, strikethrough and a completion date. The skill's convention reads: "Keep Done section for ~1 week, then clear old items".